**I wired up `onElicitation` in my Agent SDK app and assumed it would handle questions from long-running MCP tasks. Will it? If not, would an `Elicitation` hook catch them?**

Neither one runs in that case. An MCP task is a long job that an MCP server runs itself, and it can ask for input partway through. When that happens in an Agent SDK session, Claude Code asks the server to cancel the task. The Agent SDK's `onElicitation` callback isn't called, and your `Elicitation` hooks don't run. `claude -p` runs get the same treatment. In an interactive terminal session, by contrast, the task can open an elicitation dialog where you answer the question yourself.